**Q: How does the Zoom plugin rate Qt, GTK, SDL2 and OpenGL for showing Video SDK video on Linux, and what if I want to feed in my own media?**

The raw data guide for the Linux Video SDK, part of the Zoom plugin in Anthropic's knowledge-work-plugins repository, ends with a summary that labels each framework. Qt integration is recommended and GTK integration is supported. SDL2 is rated "best performance" and OpenGL "maximum performance". These choices matter because the Linux SDK has no Canvas API, so your app renders the raw frames itself. For sending your own media, the summary lists virtual devices as the means for custom media injection. The guide's examples are a virtual camera that implements `IZoomVideoSDKVideoSource` and a virtual microphone that implements `IZoomVideoSDKVirtualAudioMic`.